**Q: Where do escalation chain, watcher cadence and Slack status live in the claude-for-legal product-legal profile?**

They sit in three different areas of the map that `/product-legal:customize` shows when you edit your profile in Anthropic's Product Counsel plugin. The escalation chain (your manager, the GC, the risk committee) is under People, which also holds product partners by surface and your marketing counterpart. The launch-radar watcher cadence is under Workflow, next to matter workspaces and the launch review template. Slack status is under Integrations, which tracks the status of Jira, Linear, Asana, Slack and document storage, plus fallbacks.